**Q: I'm moving some Rust code from `client.messages()` to `client.beta().messages()`. I assume the beta calls go to different URLs and I'll have to learn new parameter names. Right?**

Neither assumption holds in the Anthropic Rust SDK. The beta resources for models, messages and message batches call the same endpoint paths as `client.models()`, `client.messages()` and `client.messages().batches()`, and their params types carry the same names. For example, `create(MessageCreateParams)` sends `POST /v1/messages` on both sides.

The return types are what change, because the beta side adds a `Beta` prefix:

| Non-beta | Beta |
| --- | --- |
| `Message` | `BetaMessage` |
| `ModelInfo` | `BetaModelInfo` |
| `MessageBatch` | `BetaMessageBatch` |
| `DeletedMessageBatch` | `BetaDeletedMessageBatch` |

Wrapper types keep their names and only the inner type is prefixed, as in `Page<BetaModelInfo>` or `EventStream<BetaMessageStreamEvent>`.